**Worked example: reading figures that Claude Haiku 5.5 extracted from Apple's statements**

In the Claude Cookbook recipe "Using Haiku as a sub-agent", Claude Haiku 5.5 sub-agents read Apple's FY2023 quarterly PDFs, which Python code first converts to PNG images. This example walks through three things in the sample output.

**A comparison table.** Net sales came back as Markdown tables that set a quarter against the prior-year quarter, with the difference in dollars and in percent. Parentheses mark a decline.

| Metric | Q2 FY2023 (Apr 1, 2023) | Q2 FY2022 (Mar 26, 2022) | $ Change | % Change |
|---|---|---|---|---|
| **Total Net Sales** | $94,836 million | $97,278 million | $(2,442) million | (2.5%) |

A second table gives the year-to-date total, and its period depends on the quarter. For Q2 it spans six months ($211,990 million), and for Q3 it spans nine months ($293,787 million).

**A derived metric.** The Q3 sub-agent computed gross margin and printed both the formula and the arithmetic:

```
Gross margin = (Total net sales − Total cost of sales) / Total net sales
Q3 FY2023: ($81,797 − $45,384) / $81,797 = 44.5%
```

Subtracting gives $36,413 million, and dividing by $81,797 million reproduces 44.5%. The prior-year line, ($82,959 − $47,074) / $82,959, yields 43.3%.

**A scope statement.** The Q2 sub-agent described the boundaries of its own PDF. It reported that the document held only quarterly and six-month year-to-date data, that it was not a full-year 10-K, and that Q4 FY2023 figures were not available in it. A full-year or Q4 number therefore has to come from a different document than the Q2 statement.